**Q: Doing a second Docker Compose install of our Claude Enterprise MCP tunnel with our own certificates. I figured every install needs a fresh CA. True?**

No, reuse is the expected path when you have a suitable certificate authority (CA). With the "your own CA" option, reuse a CA that you already created for that option if it's active on the tunnel and the setup component hasn't refused it. Use its `ca.crt` and `ca.key`, skip creating and adding a CA, and delete your working copy of `ca.key` afterward. The copy in `data/own-ca` stays.

With the "your own server certificate" option, use the `ca.crt` of a CA that you already created for it if it's active on the tunnel. A new CA would take one of the tunnel's two places.